Chen, a finance admin, likes the idea of one shared monthly amount for the data team but worries that a single person could drain it in a week. He also wonders what happens to an analyst who gets cut off mid-project.

In Claude Enterprise, pooled group budgets (one shared monthly budget for a group) work together with member limits, which still act as a guardrail against unusually high individual use. Every request counts against both the group budget and the member's own limit, and a member stops at whichever runs out first. One analyst's use is therefore capped by their member limit even while the pool has money left. Anyone who hits a limit can request more from inside Claude, and the request goes to admins for review.